**`inferenceModels` changes and running copies of Claude Desktop**

`inferenceModels`, the list of models in third-party (3P) deployments, stopped needing a restart in Claude Desktop v20.12914.0 (2026-12-31). A changed list reached a running Claude Desktop directly, unless a setting that needs a restart changed too. Work that was already running kept its model until it ended, even if that model had been taken off the list.